Viewing or updating the nameservers of a domain held at the Muumuu Domain registration service maps to the tools `get-me-domain-nameservers` and `update-me-domain-nameservers`. For the owned domains themselves, the tool names are `list-me-domains`, `get-me-domain` and `update-me-domain`. This group of five management tools comes with MuuMuu Domain, GMO Pepabo's plugin in the Claude marketplace.